**Q: We run Hex and Tableau. Does Claude Dashboards replace them, or can I hand work off?**

Claude Dashboards works alongside business intelligence (BI) and analytics tools. When a question needs deeper analysis, you can send the dashboard from Claude straight to Amplitude, Grafana, Hex, Mixpanel, Omni, Perplexity, PostHog, or Sigma and pick up the analysis there. Hex is on that list, so the handoff is supported. Tableau was not yet on it when Anthropic announced the Dashboards beta on October 8, 2026: it was listed as coming soon, together with Databricks Genie, Looker, and monday.com.